To begin a slide deck from the home screen of Claude Desktop on third-party (3P), a user enters `/slides` in the message box and adds a description of the deck after it. A design, such as a wireframe, begins the same way with `/design`. Once an administrator has enabled Design and Slides, which are off by default, both features run in a part of the app that is already enabled by default, Unified Claude.